A public library is automating catalogue cleanup. Its agent installs a Python parsing library, talks to the external tool servers declared in its configuration, and posts corrected records to `api.example.com`. Everything else on the internet should stay out of reach.

Claude Managed Agents expresses this in the environment, the reusable template for a session's container, using deny-by-default `limited` networking with three opt-ins:

```json
{
  "networking": {
    "type": "limited",
    "allow_package_managers": true,
    "allow_mcp_servers": true,
    "allowed_hosts": ["api.example.com"]
  }
}
```

`allow_package_managers` opens PyPI, npm and similar registries. `allow_mcp_servers` permits the agent's configured MCP server endpoints without listing them. Both default to `false`, so they must be set explicitly. The `allowed_hosts` entry matches `api.example.com` exactly. That list also governs `web_search` and `web_fetch`, so the API host becomes reachable by those tools too. They can be turned off with `enabled: false` on their `configs` entries in the agent toolset.